**Where to deploy internal network blocks for gateway sign-in**

An administrator declaring public IPv4 blocks for Claude Code's cloud gateway login has four places to put them, all on the machine itself: a policy helper, the Windows HKLM registry, the macOS plist, or `managed-settings.json`. Delivering the list through server-managed settings or HKCU has no effect, and user, project, and local settings files are outside its scope. This managed-only placement applies to `gatewayInternalNetworks`, which requires Claude Code v2.1.268 or later.